**Q: My contact's team has been adding people lately. I've heard the Common Room plugin reads that as a possible budget signal. Is that true?**

That's right. The Contact Signals Interpretation Guide in the Common Room plugin's contact-research skill includes company expansion among its job/professional signals, and it describes the signal as new hires in the contact's team. Its interpretation has two parts: budget may be available, and there is an expansion opportunity. The budget part is hedged with "may," so hiring suggests that money could be there without confirming it. The same group of signals also covers job changes to a new company, promotions, and title changes to a decision-maker role.